# Restricting a bundled skill by its alias in Claude Code

The bundled `/doctor` skill in Claude Code can be restricted by writing its alias, `checkup`, as the key, provided the entry sits in managed settings or in a file given with `--settings`. This route only tightens visibility and can't loosen it, and it yields to a managed settings entry that uses the skill's own name. Versions earlier than v2.1.260 didn't apply alias entries to the skill, whatever the settings source. The setting that holds these entries is `skillOverrides`:

```json
{"skillOverrides": {"checkup": "off"}}
```